**Integrations category in Claude for Government**

Integrations is a category in the sidebar of the **Config** page in the Claude for Government admin portal. It holds the tool and connector cards and their related settings, which cover connectors, plugins, and the tools Claude can use. Tenant administrators and organization owners go there to control **Web search**, **Web fetch**, **Shell commands**, the **Microsoft 365** connector, **Connectors**, and **Plugins**. The category also contains the two permission-mode settings, **Bypass-permissions mode** and **Auto mode**.